A per-axis linear rescale, with x and y each scaled independently and no offset applied, is all it takes to move Claude API coordinates onto the original image. It works because Claude pads images only at the bottom and right edges, leaving the `(0, 0)` origin in the top-left corner where it was. Before scaling, clamp each returned value to the resized image's width and height; otherwise a point reported slightly beyond the image could map outside your original.

```python
resized_w, resized_h = 924, 1307  # 1075x1520 upload, standard tier
x, y = 930, 700
x = min(max(x, 0), resized_w)
y = min(max(y, 0), resized_h)
print((x / resized_w * 1075, y / resized_h * 1520))
```